How the forecast moved after a quarter is shown in four columns, headed `FY2024E (OLD)`, `FY2024E (NEW)`, `Change` and `FY2025E (NEW)`, where "E" means estimate. Revenue, EBITDA, adjusted earnings per share and the P/E multiple change in percent, while revenue growth, gross margin and EBITDA margin change in basis points (hundredths of a percentage point). A footnote reads "Old estimates from [prior report date]." This is the Updated Financial Estimates table, placed at the bottom of page 1 by the earnings-analysis skill's template in Anthropic's anthropics/financial-services repository.